**Evals in the AI-native SDLC playbook**

Evals, in Claude Academy's AI-native SDLC (software development life cycle) playbook, are the AI-native equivalent of stage-gate QA. In practice an eval suite is a set of tasks with checks, and it runs whenever the configuration of an agent such as Claude Code changes. If a new model is swapped in or a prompt is rewritten, the suite reports whether the agent still does the work to the same standard. Running on every change is not the only option: depending on the use case, some teams may prefer offline runs on a set cadence.